**Trying out a change in an Agent SDK workshop breakout**

Seeing what a new system prompt or a different set of components does takes two moves in a breakout of Anthropic's Agent SDK workshop. Make the change in `config.py`, the file that participants edit in each breakout directory. After that, run the breakout with the workshop command, putting the breakout's name in the placeholder:

```
./workshop breakout <name>
```